**Linking a retail account in Subtotal: For Shoppers**

Subtotal: For Shoppers, a Claude marketplace plugin for asking about one's own retail purchases, links an account in two steps. Claude gives the user a secure Subtotal Link, and the user then signs in to the retailer themselves. The plugin's listing states two limits on Claude in this arrangement: "Claude never sees your retailer password and can't place orders."